A flat table of qPCR results needs to identify the sample, target and well, report the Ct and quantity figures, and record who ran the measurement, when and on which instrument. Twelve columns cover this: `sample_id`, `target_name`, `well_position`, `ct_value`, `ct_mean`, `ct_sd`, `quantity`, `quantity_unit`, `amplification_efficiency`, `analyst`, `measurement_datetime` and `instrument_serial_number`. That list is the standard qPCR column set given by the instrument-data-to-allotrope skill's guide to flattening ASM JSON into 2D CSV, found in the bio-research plugin of anthropics/knowledge-work-plugins.